Priya maintains a data pipeline and lets Claude Code run shell commands in her repository. She worries that a build script could drop files into unrelated folders or download from some unknown server, so she has been reading every command line by line before approving it.

Bash sandboxing in Claude Code addresses both worries. It limits where Claude's shell commands can write, and it limits which websites and servers those commands can connect to. Priya can turn it on for her project by typing `/sandbox` in Claude Code and picking a sandbox mode. She can also change which folders, hosts, and credentials sandboxed commands can reach.

One caveat applies: Bash sandboxing isn't a security boundary. Priya can use it to narrow what commands write and contact, but she shouldn't rely on it as one.